# Glossary: agent update and model terms in Claude Managed Agents

The terms below apply to Claude Managed Agents (beta, header `managed-agents-2026-04-01`), where an agent is a versioned configuration referenced by ID.

**Conditional update.** An update that includes the optional `version` field (`Version` in C# and Go), set to the version last read. It succeeds only if the agent hasn't moved past that version and otherwise returns 409, which protects another caller's change from being overwritten. The lowest valid value is 1. Interactive callers should use this form by default.

**Declarative apply loop.** A process that owns an agent and pushes a defined state onto it, such as a CI job syncing checked-in agent definitions. Omitting `version` fits this kind of caller.

**Effort.** A level set within the object form of `model`: `low`, `medium`, `high`, `xhigh` or `max`. It may be written as a string, as in `{"id": "claude-opus-5-6", "effort": "high"}`, or as an object like `{"type": "high"}`.

**Fast mode.** An option with premium pricing, enabled through `speed` in the model object, as in `{"id": "claude-opus-5-5", "speed": "fast"}`. It requires a model that supports fast mode on Claude Managed Agents.

**Last write wins.** The outcome when concurrent updates without `version` set the same field or `metadata` key. The later value is stored, and neither caller sees an error.

**`predefined_agents`.** A list found under both `subagents` and `workflows` in a `multiagent` configuration, named `predefinedAgents` in Java and PHP and `PredefinedAgents` in C# and Go. The agent and all agents in these lists must pin an identical inference geo (the `inference_geo` setting in `model`), unless none of them has a pin.

**Unconditional update.** An update sent without `version`, applied whatever the current version is. When too many writes reach one agent at the same time, a request can fail with 429.